# Questions and answers: submitting a plugin to Anthropic's directory

A Claude plugin bundles skills, MCP connectors, commands, and agents in one folder. Anthropic's directory is where people find plugins and add them.

**Do I have to join a partner program before submitting?**
No. Anyone on a paid Claude plan can submit a plugin without applying to a partner program first.

**I'm a member of a Team workspace. Can I submit it myself?**
On Team and Enterprise plans, the submission is made by an Owner, so a member who built the plugin needs an Owner to submit it.

**Where does the submission happen?**
In the developer portal, at https://claude.ai/directory/manage.

**What should I run beforehand?**
Validate locally first, then in the portal. With Claude Code installed, run this from the parent of the plugin folder, substituting your own path:

```
claude plugin validate ./expense-reports
```

The command names the field to fix if the manifest or a component file doesn't parse. After that, select **Validate** in the developer portal, which runs every validation check. The directory also requires a README of at least 40 words and a license, given either in the manifest's `license` field or as a `LICENSE` file.

**Who can use the plugin once it's published?**
On claude.ai, people on Free, Pro, Max, Ultra, Team, and Enterprise plans can find it and add it.

**Does that include Cowork and Claude Code?**
Only for paid plans. People on a paid plan can also add a directory plugin in Cowork and use it in Claude Code, while the Free plan is limited to claude.ai.